**The effort level as a spending control on Claude Opus 5.6**

The effort level, set in `output_config.effort` of a Messages API request, controls how much Claude Opus 5.6 thinks, and lowering it is how a developer spends fewer thinking tokens. Those tokens are charged as output tokens whether or not the response includes their text. In the Python SDK:

```python
client.messages.create(
    model="claude-opus-5-6",
    max_tokens=16000,
    output_config={"effort": "low"},
    messages=[{"role": "user", "content": "..."}],
)
```